**System prompt or skill: two places to keep frontend guidance for Claude**

A developer who has written detailed design instructions for Claude has to decide where they live. Anthropic's article "Improving frontend design through Skills" (November 12, 2025) weighs two options.

*In the system prompt.* The instructions are present for every request. A request to debug Python, analyze data or write an email carries the frontend design context along with it. Anthropic says that too many tokens in the context window can degrade performance, and it calls a lean, focused context extremely important for getting the best results from the model.

*In a skill.* A skill is a document, often markdown, that holds instructions, constraints and domain knowledge. It sits in a designated directory that Claude can reach through simple file-reading tools, and Claude loads what it needs at runtime.

| Question | System prompt | Skill |
|---|---|---|
| When does the guidance enter the context? | Upfront | On demand, at runtime |
| Do unrelated tasks carry it? | Yes | No permanent overhead |
| What triggers it? | Every request | The task at hand |

The skill route has a condition: Claude must be equipped with the skills and with the tools to read them. Given both, Anthropic says, Claude can identify and load relevant skills autonomously. Asked to build a landing page or create a React component, it can pull in a frontend design skill and apply it just-in-time.

Anthropic's mental model is that skills are prompts and contextual resources that activate on demand and give specialized guidance for specific task types. This makes effective prompts both reusable and contextual.